**Q: I searched the Anthropic client SDK for a method that starts a Claude Code routine and found nothing. What am I missing?**

There is no such method. The experimental routine fire endpoint, which starts a run of a routine (a saved configuration in Claude Code on the web), is not in the SDK. Its token model differs from Claude Platform authentication: it takes a per-routine bearer token created at claude.ai/code/routines, not an access token or Developer API key. Typical callers such as CI jobs and alerting webhooks send the HTTP request directly:

```bash
curl -X POST https://api.anthropic.com/v1/claude_code/routines/$ROUTINE_ID/fire \
  -H "Authorization: Bearer $ROUTINE_TOKEN" \
  -H "anthropic-version: 2026-10-21" \
  -H "Content-Type: application/json" \
  -d '{"text": "Sentry alert SEN-4521 fired in prod. Stack trace attached."}'
```

The web UI shows the full URL alongside the token when you add an API trigger, so you can store both as secrets.